**Choosing a key and an organization for reading plugin versions**

Get Plugin Version (`GET /v1/organizations/plugins/{plugin_id}/versions/{version}`) belongs to the Claude Plugins API, which is limited to Claude Enterprise organizations and is not offered to Claude Platform (Claude Console) organizations or those with HIPAA readiness enabled. Which key fits depends on whose Plugins are being read.

**Reading your own organization's Plugins.** Any accepted credential works: an Admin API key scoped `read:plugins` or `read:org_audit`, or a Compliance Access Key scoped `read:compliance_org_data`. The last scope is honored only while the Compliance API is enabled, so a Compliance Access Key is not an option otherwise.

**Reading a child organization from its parent.** This calls for a `read:org_audit` or `read:compliance_org_data` key that was created for all of the parent organization's linked organizations. With such a key, the `organization_id` query parameter selects a child of that parent, and the endpoint reads the child instead of the organization where the key was created. The child is identified by UUID or by its `org_`-prefixed ID.

**What to put in `organization_id`:**

| Key | Use of `organization_id` |
|---|---|
| `read:org_audit` or `read:compliance_org_data`, created for all linked organizations | May name a child organization of the parent |
| Any other key | May name only its own organization; another one returns a 404 |
| A key with no organization of its own | Must always be passed |

A key whose only scope is `read:plugins` falls in the second row, so it cannot be pointed at another organization.